A news wire already reaches its photo archive and its style-guide server from Claude Enterprise, and a developer is now standing up a second, separate deployment of the same connection. Since only the archive seems busy, the draft config for the new deployment leaves the style guide out.

That draft needs correcting. When you deploy another install of an existing MCP tunnel, use the same routes as the install already running. A route is a name paired with an MCP server's internal URL, and on Docker Compose it appears in two files: under `routes` in `config/mcp-proxy.yaml` and by name under `servers` in `config/tunnel-client.yaml`. The new install lists both servers in both files, and its `.env` uses the same tunnel ID and domain.

If the goal is just one more host beside a running Docker Compose install, the separate procedure for adding a host applies instead.